Before building a usage report, check where the organization's Claude Code usage runs. If it is on the Claude API, it is tracked and can be retrieved as daily aggregated metrics. Usage from any other Claude Code deployment won't be present in the results. That scope limit applies to the Claude Code Analytics API, which Anthropic offers as part of the Admin API.